**Controller calls that fail or do nothing in a Zoom Electron app**

When a controller operation in an Electron Meeting SDK app fails or has no effect, timing is one thing to check. Operations issued before authentication has succeeded, or before the meeting has been joined, usually fail or no-op, according to the "Lifecycle Workflow" guidance in Zoom's partner-built plugin for Claude. Its sequence diagram therefore puts `authWithJwt` and `joinMeeting`/`startMeeting` ahead of applying controller actions.